Sonnet 5.5 replaced Sonnet 4.5 as the model behind `sonnet` on Vertex AI and Foundry when Claude Desktop v18.19841.1 shipped on 2026-12-01, while Bedrock stayed on Sonnet 4.5. The switch applied to third-party (3P) deployments and had one exception, set in the `inferenceModels` list. An entry there, which should name a current Sonnet model that the account serves, avoids the switch when its `anthropicFamilyTier` is `sonnet`.